"Does this number include any discounts?" asks the finance partner at an industrial controls manufacturer. The developer's estimate for a firmware audit tool on Claude Mythos 5 simply multiplies token counts by $10 per million input tokens and $50 per million output tokens. It ignores that some jobs could be submitted in bulk and that every request repeats the same long instructions.

The missing figures are on the Claude Platform Pricing page, https://platform.claude.com/docs/en/about-claude/pricing. Its full price list includes batch discounts and prompt caching rates alongside the base prices.

For Claude Mythos 5, which requires verification through Anthropic's verification programs, the Batch API takes 50% off input and output. A 5-minute cache write costs $12.50 per million tokens, a 1-hour cache write $20, and a cache read $1. Cache read rates differ by model, so the developer looks up each candidate model in the price list instead of reusing that $1.